**`subject_prefix` for SPIRE workloads**

`subject_prefix` is the federation rule field where a SPIRE workload's SPIFFE ID is used when setting up Workload Identity Federation with the Claude API. A SPIFFE ID is an identity URI such as `spiffe://prod.example.com/ns/inference/sa/worker`. SPIRE ties it to a workload through a registration entry, which maps runtime selectors to the ID, and each workload that calls the Claude API must have one. For a workload registered earlier, note the ID it already has. For one that has no entry yet, register it.